**Reader Testing with sub-agents in doc-coauthoring**

Anthropic's doc-coauthoring skill has an automated form of Reader Testing, its stage for checking a document against a Claude instance with no context from the writing conversation. It applies when sub-agents are available, for example in Claude Code, and Claude performs it directly without user involvement. Claude first generates 5-10 questions that readers would realistically ask. For each one, it invokes a sub-agent given just the document content and the question. It then summarizes, per question, what this "Reader Claude" got right or wrong.